**We cut latency with lossy WebP, then receipt totals went wrong**

*Switched from PNG to aggressive WebP for our Claude Opus 5.6 calls. Faster, but more misreads. The originals look perfect, so compression can't be it, right?*

The originals aren't what Claude receives. Lossy formats such as JPEG or WebP in lossy mode make requests smaller, which can lower latency, but they can introduce artifacts that hurt model performance. The damage is worst when an image goes through multiple compression passes. Heavy JPEG compression, as one example, can leave text hard to read.

Capture the actual images your code sends to the Claude API and look at them. If the totals are smeared there, your compression settings don't suit this task and need easing.